**Q: What am I actually aiming for when I split documents for RAG with Claude on Vertex AI? I assumed the point was just to make the pieces small.**

Making pieces smaller is not the goal in itself. When you chunk text for a RAG (Retrieval Augmented Generation) pipeline, you want chunks that do two things: maintain semantic coherence, so that each piece holds together in meaning, and provide meaningful context when they are retrieved. A chunk that has lost the section header explaining its subject, for example, is missing important context. Chunks that fall short of this goal can bring irrelevant material into the prompt, and that can lead to completely wrong answers.